**I assumed the agent that codes the trial simulation in Clinical Trial Forecast could adjust parameters it thinks are wrong. Is that how it works?**

No. The simulation brief in Anthropic's Clinical Trial Forecast skill, which estimates the probability that a registered clinical trial meets its goal, declares the parameter sheet `params.json` authoritative. The agent building the simulation is told to implement that sheet literally. Its judgment comes in where the sheet is ambiguous. In that case it must pick the simplest interpretation that stays faithful to the sheet and write the choice down in two places: in `run_log.txt` and in the report's "Implementation choices" table.